**Q: I've been passing my subagent one free-text brief with the order id written in it. My guess is that single-agent-loop-kit would want the id as its own parameter. Correct?**

Correct. When a subagent is wrapped as a tool, step 4 of the skill in Anthropic's single-agent-loop-kit makes the brief a set of required fields. Anything the subagent cannot work without, such as the serial number or the order id, becomes a required parameter of the tool and is passed through as given. Free text is reserved for the question itself. The skill states the reason this way: "A fact that lives in a free-text brief is a fact the main agent can leave out."